# Anatomy of a generated PowerPoint template skill

When the `ppt-template-creator` skill (financial-analysis plugin, anthropics/financial-services repository) finishes with a company's PowerPoint template, it leaves a folder named `[company]-ppt-template/`. The folder holds two things: the template file at `assets/template.pptx`, and a `SKILL.md` that carries complete instructions and works without any reference to the meta skill that wrote it. The SKILL.md comes from a template whose bracketed values are filled in from analysis of the PowerPoint file.

The description in its front matter says to use the skill for company-branded pitch decks, board materials or client presentations. A line below the heading gives the template's width, height and number of layouts.

*Creating Presentations* supplies starter code that empties the template of its existing slides before adding new ones from layouts:

```python
from pptx import Presentation

prs = Presentation("path/to/skill/assets/template.pptx")

# DELETE all existing slides first
while len(prs.slides) > 0:
    rId = prs.slides._sldIdLst[0].rId
    prs.part.drop_rel(rId)
    del prs.slides._sldIdLst[0]

# Add slides from layouts
slide = prs.slides.add_slide(prs.slide_layouts[LAYOUT_IDX])
```

*Key Layouts* is a table of each layout's index, name and intended use. *Placeholder Mapping* gives one table per layout with the columns idx, type, position and use, and exact positions are required.

*Content Area Boundaries* defines the safe region for custom textboxes, tables and charts: a left margin, a top below the subtitle placeholder, a width, and a height that stops before the footer, with column and row coordinates added for 4-quadrant layouts. Content kept inside that region avoids overlapping template placeholders like titles, footers and source lines.

*Filling Content* opens with a rule: "Do NOT add manual bullet characters", because the slide master handles formatting.